An engineer's stream-handling code for the Claude API assumes that every piece of content starts empty and fills up through small updates. Some tool results come out blank, and she can't see why.

The Claude SDKs' shared rules, in the CLAUDE.md of anthropics/anthropic-sdk-rust, state that not every block has deltas, the incremental updates in a stream. Some blocks arrive complete in `content_block_start`: `redacted_thinking`, server-tool results and MCP tool results. Others arrive as a placeholder plus one delta, as compaction does. New block types keep appearing, so the rule is to default to passing a whole block through. She changes her code to keep the block as it arrived in `content_block_start` and to apply deltas only when they come.